An engineer on a bookkeeping assistant that runs Claude Fable 5.1 needs to know whether altered chat histories get rejected for her requests. She considers using a spare batch job to find out.

A batch won't tell her by status code, since the Message Batches API returns 200 either way. The preserved-thinking check matches replayed `thinking` blocks against their original conversation, and its enforcement can be probed directly. She sends the model her code targets an edited history of its own, with a thinking block after the edit, the `thinking-binding-controls-2026-08-01` beta header and no `prefix_mismatch_behavior`.

A 400 that the same request with the unedited history doesn't get means the request got the error. `thinking_mismatch_allowed` entries mean it got none. An empty array proves nothing. On Claude Fable 5.1 with the field unset, either result promises nothing about later requests.